Text printed to a terminal, updates delivered to a browser and a progress bar moving in a desktop UI are three ways to show a user that a slow tool is working. The first suits CLI applications. The second suits web applications, which can rely on WebSockets, server-sent events or polling. The third suits desktop applications, along with status displays. All three are ways for a Model Context Protocol (MCP) client to present MCP logging and progress notifications.